# Comparison: what the QC skill runs, explains and leaves for later

Anthropic's knowledge-work-plugins repository contains a bio-research plugin with a skill called single-cell-rna-qc, for quality control (QC) of single-cell RNA-seq data. The topics it covers fall into three groups.

**Run by the script.** The pipeline `scripts/qc_analysis.py` calculates QC metrics, filters cells with MAD (median absolute deviation) thresholds, removes genes detected in few cells, and generates before and after plots.

**Explained in the reference.** The file `references/scverse_qc_guidelines.md` describes every QC metric and its importance, and it sets out why MAD-based thresholds are better than fixed cutoffs. It also offers guidance on reading histograms, violin plots and scatter plots, on gene annotations that differ by species, and on when and how to adjust filtering parameters. Ambient RNA correction and doublet detection appear there as advanced QC considerations.

**Listed as next steps.** The skill names these typical downstream analysis steps after QC:

| Downstream step | Tools or methods the skill names |
|---|---|
| Ambient RNA correction | SoupX, CellBender |
| Doublet detection | scDblFinder |
| Normalization | log-normalization, scran |
| Feature selection and dimensionality reduction | none named |
| Clustering and cell type annotation | none named |

Two topics belong to both the second and third groups. Ambient RNA correction and doublet detection are discussed in the reference file and also head the list of downstream steps, where SoupX and CellBender are named for the first and scDblFinder for the second. Neither is among the four steps that the pipeline script performs.